**Q: Odd bug: whenever a tool needs approval, my PHP script quits before the Claude Managed Agents session finishes the task. My exit test is `$event->type === 'session.status_idle'`.**

That exit test is too broad. A `session.status_idle` event carries a stop reason, and when `$event->stopReason->type` is `requires_action`, the session is waiting on your client, for instance for a tool confirmation. Breaking there drops the stream while the turn is still unfinished.

Exclude that case so the loop keeps streaming:

```php
if ($event->type === 'session.status_idle' && $event->stopReason->type !== 'requires_action') {
    break;
}
```

Staying in the loop is half of the fix. You also have to answer the paused call: when an `agent.tool_use` or `agent.mcp_tool_use` event has `evaluatedPermission === 'ask'`, send `allow` or `deny` with `$client->beta->sessions->events->send()`.